`unknown` and `valid` are the two `status` values from `mcp_oauth_validate` that ask nothing of the end user. The operation, part of Claude Managed Agents (beta), diagnoses refresh failures on `mcp_oauth` credentials, the OAuth tokens for MCP servers that are stored in vaults. `unknown` signals a transient error, specifically a 5xx, a 429 or a network failure, and the response is to wait and then retry. `valid` says the token works, so no action is required.